**Q: New admin here. Some files on our machines must stay secret from Claude in Claude Desktop Code sessions. Which setting do I pick?**

Don't depend on a setting alone for that. Keep files that must stay secret where the user's OS account can't read them.

Three controls limit reads in Code sessions, and each has gaps:

* A `Read(…)` rule in `disabledBuiltinTools` applies to Claude's file tools, but only in part to shell commands.
* `blockReadsOutsideWorkingDirectories` limits reads outside the session's folder and allowed roots, but users can re-open paths in their own Claude Code settings.
* The sandbox limits shell commands, but it doesn't run on Windows devices. Hooks that run a command and local (stdio) MCP servers run outside it everywhere.